# Code review: an overnight Managed Agents job in Rust

The pull request starts a Claude Managed Agents session (beta) through the Rust SDK and lets it run with nobody watching. The author means to cap spending at $25. The relevant lines:

```rust
let cap = BetaMonetaryAmount::builder().amount("25").currency(BetaCurrency::Usd).build();
let params = SessionCreateParams::builder()
    .agent(&agent_id)
    .environment_id(&environment_id)
    .build();
// TODO: attach `cap` once the session is running

fn approve(_name: &str, _input: &serde_json::Value) -> bool {
    true
}
```

**The amount uses the wrong unit.** Budget amounts are strings in cents, so `"25"` is twenty-five cents. For $25.00, write `.amount("2500")`.

**The TODO cannot be completed.** Managed Agents does not allow a budget to be added after a session is created, so `cap` has to go into these parameters now. The builder portion is right: it names the existing agent and environment by ID. The budget is chained after `.build()`:

```rust
let params = SessionCreateParams::builder()
    .agent(&agent_id)
    .environment_id(&environment_id)
    .build()
    .budget(BetaManagedAgentsBudget::limit(cap));
```

**`approve` allows everything.** This is the function, written by the application, that answers when a tool call pauses for approval, which can happen under the `auto` permission policy. An application should never allow every paused call, and returning `true` unconditionally does exactly that. Since this job is unattended, paused calls should be denied:

```rust
fn approve(_name: &str, _input: &serde_json::Value) -> bool {
    false
}
```

Changes requested on all three points.